**Five claims heard during preserved thinking audits, and why each fails**

Preserved thinking is the Claude API check, on models such as Opus 5.5+ and Claude Fable 5.2, that a replayed `thinking` block still sits after the same `system` prompt, `tools` and messages that produced it.

**"The scan printed nothing, so we comply."** An edit can always be written in a form the regex patterns do not recognize. Detection is the job of the pair diff, which compares consecutive captured requests.

**"The scan printed twelve lines, so we have twelve bugs."** The command below emits `file:line` leads grouped by cause. Each must be read and then confirmed by the pair diff or the API's response before it counts as a finding.

```text
python3 shared/preserved-thinking-migration/prefix_diff.py --scan path/to/repo
```

**"Our system prompt is a constant, so prompt assembly is clean."** The first user message needs the same inspection. In either location, look for the date or time, working directory, account or user line, git status, memory or instruction files re-read from disk, feature flags, model or client version strings, and token or turn counters.

**"We declare one dispatcher tool, so tool changes cannot affect us."** If the functions behind that generic tool are named in the system prompt, adding or dropping one rewrites the prompt. Leave the prompt fixed and append a message such as "You can now call X".

**"We store every thinking block, so thinking handling is fine."** Storage must also leave the blocks unchanged. Text that was truncated or re-wrapped makes a modified thinking block, which produces its own 400. Two more paths deserve a look: code that reorders the blocks, and a retry that answers a 400 by stripping them with no record that it did so.